`edit_tool`, `multi_edit_tool`, `write_tool` and `notebook_edit_tool` are the four keys of `tool_actions` in the Claude Code Analytics API, an Admin API. They correspond to Claude Code's Edit, MultiEdit, Write and NotebookEdit tools. Each holds two raw counts rather than a percentage: `accepted` and `rejected`, the number of proposals the user took and declined.

```json
"edit_tool": {
  "accepted": 45,
  "rejected": 5
}
```